Plotting `dominant_type`, `prop_T_cell` and `prop_Tumor` right after deconvolution works because the pipeline in the Bio-Research plugin's scvi-tools skill (anthropics/knowledge-work-plugins) has already placed such columns in `adata_spatial.obs`: a proportion column per reference cell type plus the dominant type per spot. Alongside the annotated spatial AnnData, the caller unpacks `ref_model`, the CondSCVI model trained on the single-cell reference, and `spatial_model`, the DestVI model that estimated the proportions. All three come from `deconvolve_spatial`.

```python
adata_spatial, ref_model, spatial_model = deconvolve_spatial(
    adata_spatial,
    adata_sc,
    cell_type_key="cell_type"
)

sq.pl.spatial_scatter(
    adata_spatial,
    color=['dominant_type', 'prop_T_cell', 'prop_Tumor'],
    ncols=3
)
```